A developer writing a climate-data explainer bot gives her Claude agent a command line for crunching spreadsheets plus live web search, then asks how far Anthropic's research scores apply to it.

The agent in Anthropic's DeepResearch Bench II runs of November 3, 2026, worked differently. Claude Sonnet 5.5, Claude Opus 5.5, Claude Fable 5.1, and pre-release Claude Fable 5.2 had no shell. They used search and fetch tools hosted by the evaluation harness, over an Anthropic web index holding nothing dated after March 17, 2026. Each task's source article was filtered out, along with the benchmark's own paper and dataset. The agent made 12 to 33 searches per task, refused attempts counted, and about a quarter of fetches returned an error.

Neither her shell nor her live search was part of that setup, so she should compare models on Claude Platform with her own tools and tasks.